The command finished in his terminal, and now a volunteer coordinator at a community garden wants proof that Claude Code can really see his Asana account. The Asana plugin's `/asana-setup` command ends with a step for authenticating and verifying the connection to Asana's V2 MCP server, and it has three parts.

First, on first use Claude Code opens his browser for Asana consent, and he approves it. Second, he runs `/mcp` inside Claude Code and confirms that `asana`, the name he gave the server in `claude mcp add`, shows as **connected**. Third, he tests the connection with an actual request, asking "list my Asana workspaces". Adding the server comes before all of this, and the browser approval is the point at which he authenticates with Asana.